**`SDKResultMessage` and `ResultMessage`**

`SDKResultMessage` (TypeScript) and `ResultMessage` (Python) are the types of the result message that ends the Claude Agent SDK's agent loop. The message includes `total_cost_usd`, the cumulative cost estimate. When only the estimated total matters, per-step usage on assistant messages can be ignored, and the last nonzero `total_cost_usd` value is the one to read. The figure is a client-side estimate, not billing data.

```python
total = 0
# for each ResultMessage:
if message.total_cost_usd:
    total = message.total_cost_usd
```